**Turning extended thinking off for all Claude Code sessions**

Extended thinking needs no switching on in Claude Code, because models that support it think by default. Switching it off across sessions is done through `/config` by most users, or by hand in a user, project, local or managed settings file:

```json
{
  "alwaysThinkingEnabled": false
}
```

Only `false` matters for `alwaysThinkingEnabled`; writing `true` leaves things as they already are. The Fable models, Haiku 5.5, Sonnet 5.5 and Opus 5.5 are examples of models that always think, so the `false` value does nothing for them. Adaptive-reasoning models on third-party providers may also keep thinking.